Comparing a company's earnings results with consensus estimates, and drawing out the main points, is a task that a Claude marketplace plugin illustrates with a sample request: "Analyze AAPL earnings results vs consensus estimates and highlight key takeaways". AAPL serves as the example stock. This prompt appears under the label Earnings Analysis in the listing for the Equity Research plugin.